**Runbook: retiring a custom tool without stranding sessions**

*Scope.* A Claude Managed Agents (beta) agent declares the custom tool `get_order_status`, and a Python SDK `EnvironmentWorker` in a self-hosted sandbox implements it. The tool is no longer wanted.

*Why order matters.* A custom tool call is a handshake. The agent emits `agent.custom_tool_use` and does not continue until a matching `user.custom_tool_result` arrives from your code. The worker replies only for tools that were registered with it. A tool that is still declared on the agent but served by no worker or client leaves the session paused with the stop reason `requires_action`.

*Step 1: find both halves.* Search for the name. The agent's `tools` list holds a `custom` entry with `"name": "get_order_status"`, and the worker holds the Python function `get_order_status`. The two are paired by that identical name.

*Step 2: take the declaration off the agent.* Leave the worker untouched for now, so the tool is never declared without a server.

*Step 3: trim the worker's factory.* The current argument combines the built-in toolset, unpacked with `*`, and the custom function:

```python
tools=lambda env: [*beta_agent_toolset_20260401(env), get_order_status],
```

Delete only the function, keeping the unpacked toolset so that the built-in tools stay registered:

```python
tools=lambda env: [*beta_agent_toolset_20260401(env)],
```

*If the steps were reversed.* A session showing `requires_action` for this tool does not resume by waiting. It remains paused until something posts the result, so have a worker or client send the matching `user.custom_tool_result`.